The grades 6–8 Investigation phase in Anthropic's `k12-lesson-plan-creation` skill is a quantitative investigation or data analysis. The SEP (science and engineering practice) is assigned explicitly. Mathematical reasoning is central, through graphs, rates, proportions and computational models as appropriate, and students analyze, interpret and make sense of data instead of only recording it. The plan names three or more look-fors with specific behaviors and teacher moves, for both the SEP in use and the foregrounded CCC (crosscutting concept).